**Decision guide: a question about Amazon, Anthropic or Claude in Amazon Bedrock**

Questions that mention both Amazon and Anthropic lead to different places, depending on what the person wants to know.

*The question is about the business relationship.* Anthropic and Amazon work together in what the Claude Help Center calls a strategic collaboration. The Help Center's entry on it, dated March 16, 2026, sits in the Amazon Bedrock collection of articles and supplies no details of its own. It sends readers to a press release, which is therefore the document to consult. Suppose an analyst preparing a briefing searches the Help Center for what the two companies agreed. She finds the entry, sees one line directing her to the press release, and continues her research there.

*The question is about getting started with Claude on Amazon's service.* The collaboration entry contains no access instructions. It lists "How do I get access to Claude in Amazon Bedrock?" as a related article, and that title matches the need.

*The question is about Claude API prices.* The collaboration entry gives no prices either. Its related articles include "How can I learn more about Claude API pricing?"

When citing the March 16, 2026 entry, attribute to it only that the collaboration exists and that a press release covers it.